Ben runs his dataset of tasks through the Claude API and opens the results expecting short answers. Each response is far longer than he needs. His first guess is a bug in the code that collects the output.

The likelier cause is his prompt template, which matches the deliberately simple starting point of the Python evaluation pipeline in the Claude Academy course "Building with the Claude API":

```python
prompt = f"""
Please solve the following task:

{test_case["task"]}
"""
```

This template states the task and gives no formatting instructions, so Claude will likely return more verbose output than required. The course treats this as the kind of issue that is addressed by iterating on prompt design. Ben's next step is to add specific formatting instructions to the template, run the dataset again, and read the new outputs.